An engineering manager named Tomasz hears that Claude Code can run several cooperating instances under one coordinating session. He wants to know whether his group can plan a release around that capability, and why nobody has seen it on a fresh install.

He is describing agent teams, in which a lead Claude Code session assigns work to independent teammate sessions. Nobody has seen it because agent teams are disabled by default and stay off until `CLAUDE_CODE_EXPERIMENTAL_AGENT_TEAMS=1` is set in settings.json or the environment.

For planning, the status matters more than the switch. Agent teams in Claude Code are experimental, and they have known limitations in three areas: session resumption, task coordination and shutdown behavior. Tomasz should weigh those three areas before his developers rely on a team for release work.